A platform administrator agrees to let a dependency cleanup run overnight in Claude Code, with two worries: it might change something outside the task, and it might keep going at growing cost.

An unattended Claude Code run needs a boundary and a cap. The boundary can come from permission rules, the `dontAsk` permission mode (which refuses most calls that would have prompted and weren't pre-approved), a container or VM, a worktree (a separate fresh checkout), or a single branch that the run may push to. The cap can be `--max-turns` or `--max-budget-usd`, both used with `-p`, or a spend limit.

```bash
claude -p "Remove the unused imports in src." \
  --allowedTools "Read,Edit" \
  --permission-mode dontAsk \
  --max-turns 20
```

Here `-p` runs once and exits, and a run that hits the turn limit exits with an error.